# Counting pages in an uploaded brochure

A real estate agency wants to refuse brochures longer than its template, so its screening code needs the actual document. On Claude Enterprise, an Inference hooks file frame (file checks are in beta) supplies that through `file.content`, which is always present and takes one of two shapes.

With `type` `base64`, `data` holds the whole file as the upload route received it, in padded base64 per RFC 4648 section 4. With `type` `not_sent`, there is a `reason` instead: `not_supported` when the upload route doesn't send content, `not_enabled` when the organization hasn't turned content on, or `null` when neither fits.

```python
import base64

content = frame["file"]["content"]
if content["type"] == "base64":
    document = base64.b64decode(content["data"])
else:
    document = None
    why = content["reason"]
```

The Python server should treat the decoded bytes as unchecked caller input, and it needs its own policy for the `None` case.